**Q:** Chatty question from someone porting a hand-rolled HTTP client: I used to parse `retry-after` myself and sleep before trying again. Now that I'm on the Anthropic Go SDK, do its automatic retries fire instantly, or do they respect that header?

**A:** They respect it. Between attempts, the Go SDK waits as long as the response's `retry-after` header says. When there's no such header to follow, it uses a short exponential backoff. So the SDK's own retries, up to two by default, already include a wait without sleep logic from you. One related detail: if you pass a context with a timeout, that timeout does not start over when a request is retried. Use `option.WithRequestTimeout()` for a per-retry limit.